**A custom role in our Claude Enterprise org shows only a couple of permission rows, and one says `capability_access_all_ga`. So it barely grants anything?**

It grants far more than the row count suggests. When the Admin API lists a role's permissions, an `organization` resource with either of these actions is a blanket grant:

- `capability_access_all` covers every product feature.
- `capability_access_all_ga` covers every stable product feature, meaning those without a beta or research preview label.

The API reports the grant as one row and doesn't expand it into a row per feature. When you total up a role's access, count everything that the variant describes, including features that no other row mentions. The blanket excludes model access, `permission_`-prefixed admin-panel permissions and `inference_hooks_inspection`.